**Editing a Helm-only shutdown procedure so it fits Argo CD and `kubectl apply`**

A team that was replacing a Claude Enterprise MCP tunnel marked "This is a beta tunnel" had the old tunnel installed on three Kubernetes clusters, each deployed with a different tool. Their procedure for stopping an old install covered Helm alone:

```bash
kubectl -n mcp-tunnel scale deployment/mcp-tunnel --replicas=0
kubectl -n mcp-tunnel wait --for=delete pod --timeout=330s \
  -l app.kubernetes.io/instance=mcp-tunnel,app.kubernetes.io/component=gateway &&
  helm uninstall mcp-tunnel -n mcp-tunnel
```

For the Helm cluster this needs no edit. The deployment drops to zero replicas, `kubectl` gives the gateway pods up to 330 seconds to be deleted, and the `&&` lets `helm uninstall` run only when that wait succeeds. Every install of the old tunnel gets its own run, under its own name, which is `mcp-tunnel` by default.

The other two clusters use a shorter form, with `helm uninstall` and the `&&` before it dropped:

```bash
kubectl -n mcp-tunnel scale deployment/mcp-tunnel --replicas=0
kubectl -n mcp-tunnel wait --for=delete pod --timeout=330s \
  -l app.kubernetes.io/instance=mcp-tunnel,app.kubernetes.io/component=gateway
```

**Edit for the Argo CD cluster.** One line goes above the commands: turn off automated sync first. Another goes below them: once the pods have disappeared, delete this install's Application.

**Edit for the `kubectl apply` cluster.** Nothing is added above the commands. Below them, the procedure says to delete from the cluster the resources in this install's manifests, again only after the pods are gone.

**Edit for all three.** The draft did not say what to do when the wait times out. The added instruction is to run `kubectl -n mcp-tunnel get pods`, look for a stuck pod, and only afterward repeat the stop commands.